**Q: My project has a `verify` skill and I'm on a recent Claude Code, but Claude commits without running it. What should I look at?**

First confirm that you have Claude Code v2.1.286 or later and that the skill loaded from the enterprise, personal or project location at session start. Then check two switches, because either one removes the instruction to run a `verify` or `simplify` skill before each commit.

1. **Invocation.** If Claude is stopped from invoking the skill, for example with `disable-model-invocation: true` in its frontmatter, Claude doesn't get the instruction.
2. **Git instructions.** If `includeGitInstructions` is turned off, the instruction is gone, and so are the rest of Claude Code's built-in commit and PR instructions.

Changes to docs or tests are exempt even when everything is set correctly.